**Does marking customers as eligible come before or after the traffic split? I'm sequencing tickets for our zero data retention launch on Claude.**

After. For a platform offering zero data retention (ZDR) to its own customers, which Anthropic calls end customers, the tickets line up like this:

1. **Check.** Compare your end customers with Anthropic's criteria. One way is to match them against Anthropic's eligibility list, which you do on your own systems.
2. **Separate.** Split eligible traffic from other traffic.
3. **Mark.** Once you have created user profiles, mark the end customers who are eligible.

Give the marking ticket a dependency on user profile creation, since it can't happen without the profiles. These steps apply to the Claude models that the eligibility check covers.